**Is there a setting to make Claude organization invites expire after 48 hours? Our team prefers short-lived links, and I can't find the option anywhere.**

You can't find it because it doesn't exist. An invite to join an organization expires 21 days after it is issued, and that period isn't configurable, so it can be neither shortened nor extended.

If 21 days is longer than you want an invite to stay open, delete it yourself once it's no longer needed. The Admin API manages organization invites, and deleting pending invites you no longer need is a recommended practice. An invite that is left alone and never accepted lapses at the 21-day mark.